"Yes, go ahead" is the kind of reply that releases a proposed correction to a spreadsheet. Until it arrives, the data stays untouched while the user reviews the error, the calculation, the suggested remedy and its effect on the workbook. This confirmation step is how Claude in Excel handles the problems it finds, keeping the user in control of what changes.